Agents are now a primary consumer of team documentation at Anthropic, so meeting notes and artifacts there are written to be findable by them. Decisions get recorded in channels, docs and notes, new channels start out public within the organization, and workspaces and document sharing settings match a handful of company security boundaries. AI also receives the tools and information its job needs. Anthropic acknowledges that an internally public default can demand cultural shifts. Its article "Building effective human-agent teams" groups these practices under the name working in public.